Legal holds in Anthropic's litigation-legal plugin (claude-for-legal repository) are issued, refreshed and released by the `/legal-hold` skill, and it does this work with the in-house team's own house template. The template is collected ahead of time, together with the protocol for issuing a hold and the cadence for refreshing one. That collection happens in the House style pillar of the in-house path of the plugin's setup skill, `/cold-start-interview`.